**Troubleshooting: the session memory is missing or is not refreshing**

*Applies to:* the Python class `InstantCompactingChatSession` from the Claude Cookbook recipe "Session memory compaction", which uses the Anthropic Python SDK. Its session memory is a summary of the Claude conversation, prepared in the background so that compaction is instant.

Two checks decide when background work starts:

```python
def _should_init_memory(self) -> bool:
    return (
        self.session_memory is None
        and self.current_context_window_tokens >= self.min_tokens_to_init
    )

def _should_update_memory(self) -> bool:
    if self.session_memory is None:
        return False
    tokens_since = self.current_context_window_tokens - self.tokens_at_last_update
    return tokens_since >= self.min_tokens_between_updates
```

**`session_memory` is still `None` after several turns.** Compare the token count with `min_tokens_to_init`, which defaults to 7500. The first summary is triggered only at that soft threshold. It is then created proactively in the background, in contrast to traditional compaction.

**Lowering `min_tokens_between_updates` did not produce the first summary sooner.** That setting (default 2000) applies only after the initial memory exists. Before then, `_should_update_memory` returns `False`.

**The summary omits the latest messages.** An update needs enough new tokens since the previous one. Inspect `tokens_at_last_update`, the count that new tokens are measured against, and `last_summarized_index`, the index of the last message that the session memory includes. Messages after that index have not been summarized yet.

**Updates come too often or too rarely.** After the first summary, the instant compaction pattern allows a refresh after every subsequent turn or periodic refreshes at natural breakpoints, such as every ~10k tokens or 3+ tool calls. In this class, `min_tokens_between_updates` sets the token interval.